**Which authorization server receives Claude-issued assertions**

Identity assertions that Claude issues for an MCP server (enterprise managed authorization with `managed_auth_mode` set to "claude") go to exactly one recipient, the authorization server an administrator confirmed. Changing the MCP server's URL is one way to end up with no confirmed recipient, and the gap lasts until an administrator confirms again. Modes other than "claude" never have one. The Claude Compliance API (`GET /v1/compliance/activities`) shows the confirmed issuer identifier after each settings change, or null if there is none, in `authorization_server_issuer` on the `mcp_server_managed_auth_updated` activity.